**Q: I changed a value in Claude Code's `settings.json` and it's being ignored. I figured that file had the final say. What could beat it?**

Three things to check:

1. **Managed settings.** If your organization deploys these, they take precedence over every settings file and over any `--settings` value, apart from some exceptions.
2. **CLI flags.** Flags such as `--permission-mode` or `--settings` override `settings.json` for that session.
3. **Environment variables.** Some take precedence over their equivalent setting. This varies, so look up the specific variable in the environment variables reference instead of assuming that it wins or loses.

Note the order of the first two: passing `--settings` overrides your `settings.json`, but it doesn't override managed settings outside those exceptions.